# Assembly Without Authorship: Step 5 of the Clinical Trial Protocol Skill

The clinical-trial-protocol skill in the anthropics/healthcare GitHub repository is a Claude Code skill that drafts clinical trial protocols for medical devices or drugs. It works in steps and saves each step's output as a file in a `waypoints/` folder. Step 5, Concatenate Final Protocol, differs from the drafting steps before it because it writes no protocol text. It is a simple concatenation, meaning that existing files are joined end to end, and every part of the protocol was already generated in Steps 2, 3 and 4.

The join is one shell command:

```bash
cat waypoints/02_protocol_foundation.md waypoints/03_protocol_intervention.md waypoints/04_protocol_operations.md > waypoints/protocol_complete.md
```

One new file results. `waypoints/protocol_complete.md` holds the complete protocol, all 12 sections of it, and runs to about 5,000-15,000 lines.

The three inputs stay in place afterward. `waypoints/02_protocol_foundation.md` still holds Sections 1-6, `waypoints/03_protocol_intervention.md` still holds Sections 7-8, and `waypoints/04_protocol_operations.md` still holds Sections 9-12. A reader who looks in the folder after Step 5 therefore finds both the parts and the whole.

The skill's notes for Step 5 call the concatenated file the final deliverable in markdown format and describe it as "production-ready markdown suitable for version control." That phrase sits alongside firm disclaimers. The completion summary that Step 5 displays calls the document a draft for planning and discussion purposes only, and it lists biostatistician review, clinical expert review and IRB review and approval among the items required before a study begins.